**Worked example: bringing the Managed Agents MCP server up over HTTP**

An engineer wants colleagues to reach the workspace's Claude Managed Agents from claude.ai. She uses the HTTP transport of the TypeScript MCP server quickstart in anthropics/claude-quickstarts (`managed-agents/mcp-server-typescript`).

Her first `bun run http` ends with `FATAL: MANAGED_AGENTS_MCP_TOKEN must be set`. That command loads `.env` from the quickstart's directory, and her bearer token is there, but it is only 20 characters long. The same message appears for a missing token and for one shorter than 32 characters, so she replaces it with a longer one.

She then moves to the Docker image, which sets `HOST=0.0.0.0`, and gets `FATAL: HOST=… is not loopback, so ALLOWED_HOSTS is required`. Naming the public hostname in `ALLOWED_HOSTS` clears the error.

A test through a tunnel returns HTTP 421, because the tunnel's `Host` header isn't in `ALLOWED_HOSTS`. She adds that hostname, with the port if the client sends one. A request from a web page returns HTTP 403: it carried an `Origin` header not listed in `ALLOWED_ORIGINS`, which indicates a browser and not an MCP client.

Next the connector reports "couldn't connect". For that message and for HTTP 401, the candidates are a wrong URL, an unreachable server or a token mismatch. Her connector still held the old token.

Before inviting anyone, she reviews cost. Usage bills to the Anthropic credentials in the server config and not to each chat user's account, which is intentional so that non-technical users need no keys. She sizes the workspace limits accordingly and considers the other lever, an agent-level session budget.